Comprehensive Assumption Listing is Phase 2 of the Risk Assessment and Assumption Analysis skill in Anthropic's Bio-Research plugin. Here Claude works with the user to write down every assumption the project makes, from its inception through its conclusion. Each one falls into one of two categories. Type A holds assumptions about biological reality, while Type B holds assumptions about technical capability.